The Zoom plugin's iOS Video SDK skill recommends a specific design for session handling: "Prefer a deterministic session state machine to avoid UI desync." UI desync is the condition in which an app's interface no longer matches the actual state of the session. The advice applies to iOS apps built on the Zoom Video SDK, which map participant and media delegate events to UI state, and it is phrased as a preference.